The pact-coverage skill in the Swagger Contract Testing plugin, listed in the Claude marketplace, runs a coverage check on existing Pact consumer tests. It looks for what those tests do not exercise in four areas: API operations, status codes, request body required fields and response body required fields. The plugin also has an agent that shares the name pact-coverage.